How recent is the assistant's knowledge? A film-club discussion app wants to print an honest one-line answer under its chat box, which runs on Claude Opus 4.7. The developer's first draft says April 2026, since the model was released on April 16, 2026.

The release date is the wrong number for this. Claude Opus 4.7 has two knowledge-related dates, and both are January 2026: the training data cutoff and the reliable knowledge cutoff. The second term means the date through which the model's knowledge is most extensive and reliable, which is exactly what the notice is trying to convey.

The line should therefore read something like "Knowledge is most reliable through January 2026." For films released later, the app can supply details as text in the request to Claude Opus 4.7.